`morning-plant-pulse`, the overnight chain in the Claude for Manufacturing plugin, can read a CMMS (computerized maintenance management system) connector such as Limble. The skill calls the absence of Limble, or of any live CMMS connector, "negligible for this chain." Its reasoning is that the chain is an overnight batch, so an export cadence is already the correct cadence: maintenance rows arrive in the same scheduled drop as production and planning. One requirement applies in that case. The freshness banner must name maintenance as an export-sourced input so nobody assumes it is live.